Someone new to the Claude API is building a murder-mystery party generator with Claude Sonnet 5.5. They wrote a retry that passes refused requests to another model, heard that the repeat caching cost can be reduced, and wonder why this takes an extra header at all.

The reduction comes from fallback credit: a refusal returns a `fallback_credit_token`, and a retry that sends it is billed as if the conversation had been on the second model from the start. Fallback credit is in beta, and beta headers are how Claude Platform opens experimental features and new model capabilities before they become part of the standard API. Using it therefore requires one.

Send `fallback-credit-2026-07-01` on the first Messages API request and on the retry. The Claude API also lists `server-side-fallback-2026-07-01`, `fallback-credit-2026-06-01` and `server-side-fallback-2026-06-01` as valid choices. A token that fails returns a 400 error by default.